A developer who has lost the value of a Claude Platform API key cannot read it back through the Admin API. What an organization admin gets from endpoints such as Retrieve API Key or List API Keys is a hint of the secret with part of it hidden, and the full secret is never included. The route to a working key is the Claude Console: open the API keys page (`platform.claude.com/keys/api-keys`) and create a new one.